**`code_challenge_methods_supported` in OAuth 2.0 Authorization Server Metadata**

The `code_challenge_methods_supported` field is how a Model Context Protocol (MCP) client verifies that an authorization server supports PKCE, the verifier-challenge mechanism that protects authorization codes. If the field is absent from OAuth 2.0 Authorization Server Metadata, the server does not support PKCE and the client MUST refuse to proceed. The 2026-07-28 MCP authorization specification requires clients to rely on metadata for this because neither OAuth 2.1 nor the PKCE specification defines a way to discover PKCE support.